**Access all my projects** is a switch in Claude Duet's settings. Turning it on lets Claude in your projects in Claude Code Projects (public beta) access your other projects, a capability of Pro, Max, and Ultra plans. It reaches projects whose **Let Claude access this project from elsewhere** setting shows as off, either because you never changed it or because you turned off access to them in Claude Duet. Turning the switch off later doesn't reverse the effect: the projects it opened stay open.